Hana answers the phone for an electrical contractor. A typical call brings a new customer, a new address to work at, or a correction to something entered last week, and she wants to know which kinds of records she could add or edit through Claude. The Jobber plugin in the Claude marketplace lists create and update tools for three record types: clients, properties, and requests.

```
create_client      update_client
create_property    update_property
create_request     update_request
```

Each of the three types has one tool named for creating it and one named for updating it. These six are all of the create and update tools among the plugin's 20 listed tools. The listing also says that users review and approve changes before they are made.